**Connectors, plugins, and skills in Claude Desktop for Claude for Government**

Claude Desktop connected to Claude for Government gathers its extensions in one place, the **Plugins** item in the sidebar. Earlier versions of the app label the same item **Customize**. Three kinds of extension are managed there.

A *connector* lets Claude reach another service. Microsoft 365 is one example. When the organization has set it up, the user selects the button next to it and signs in with a Microsoft work account. From then on Claude can search the user's mail, calendar, and files and read the user's Teams chats. Its reach stops at what that person can already open. Claude can run Microsoft 365 searches without asking the user first.

A *skill* teaches Claude one task in the user's own way. It is set up once and then reused. If the organization allows it, selecting **Add** under **Skills** lets the user write a skill or upload one, and the new skill appears in the list. Skills added this way stay on that computer. When a request falls within what a skill covers, Claude can load it on its own.

A *plugin* is a package of skills and commands. The Plugins page lists the plugins that are already installed, and opening one reveals its skills and a way to switch it on or off. The same page shows what the organization offers, so users can look through those plugins and install the ones they want.

A user who expects a connector, plugin, or skill and cannot find it should ask the organization's owner.